**Names that left or changed in the `anthropic` Python SDK between 0.x and 1.x**

The 1.x release of the `anthropic` Python SDK restructured no method, but it dropped long-deprecated surface. Much of that surface can be recognized by name alone, which makes it easy to locate in an existing codebase.

The largest removal is the Text Completions API. Four strings identify code that still relies on it: the call `completions.create`, the names `HUMAN_PROMPT` and `AI_PROMPT`, and the parameter `max_tokens_to_sample`.

A second removal is the class `LegacyAPIResponse`. A type annotation or import that mentions it, or that mentions `_legacy_response`, has to change. Raw-response call sites, which are the calls made through `with_raw_response`, need review as well, whether or not the class is named near them.

Several exports were renamed or removed. The names to look for are `BetaBase64PDFBlockParam`, `READ_MAX_BYTES`, and `ProxiesTypes` or `Transport` imported from `anthropic`, along with `AsyncTransport` or `ProxiesDict` imported from `anthropic._types`. The origin of the import matters here. A class called `Transport` that comes from another library has nothing to do with the upgrade.

`output_format` is a different case, because one form of it survives. The helper argument written as `output_format=Model`, which passes a model class, is unchanged in 1.x. A raw dict written as `output_format={...}` is affected by the upgrade. The same search term finds both, so each match has to be sorted by the kind of value that it passes.

Once 1.x is installed, a type checker such as `pyright` or `mypy` flags nearly all required edits, and its output is a useful cross-check on these searches.